**Starting a cost basis report export from TRES Finance**

Getting a cost basis report out of TRES Finance, for instance as an `"XLSX"` file, begins with two queries in the tres-cost-basis skill of the TRES Finance plugin for Claude Code. First the skill finds out which exports exist; each entry has a `name`, `exportType`, `entitiesType` and `llmDescription`, and the query that returns them is `availableReportTypes`. The export itself is launched by supplying a name, format, currency and output format to `organizationBalance`:

```graphql
query ExportCostBasisReport(
  $exportName: String,
  $exportFormat: String,
  $currency: String,
  $outputFormat: ReportOutputFormat
) {
  organizationBalance(
    exportName: $exportName,
    exportFormat: $exportFormat,
    currency: $currency,
    outputFormat: $outputFormat
  ) {
    totalCount
  }
}
```